**Letting a user follow an agent's progress right after launch**

A script that starts a Claude Managed Agents session can give its user a clickable link for watching the agent's messages and tool calls arrive live. The link needs two values: the new session's ID and the workspace that owns the API key used to create it. Writing `default` as the workspace is valid only for keys in the org's Default workspace. Placed into `https://platform.claude.com/workspaces/{workspace}/agents/sessions/{session_id}`, those values open the session's trace view in the Anthropic Console, which exists for all sessions.